**All I get from my Claude Managed Agents advisor is `[{"type": "redacted"}]`. Bug in my stream parser?**

Your parser is fine. Whether a client may read advice in Managed Agents (beta) is the advisor model's policy. `claude-opus-5-6`, for example, returns redacted results, so every client surface shows that placeholder while the agent reads the full advice server-side.

For readable text on the event stream, pick an advisor that returns plaintext, such as Claude Opus 4.8. That swap isn't always open to you: some agent models pair only with redacted-result advisors, so check the advisor tool's model compatibility table first. Even with a plaintext advisor you see only the advice, because the advisor's thinking is never surfaced.